A self-hosted Claude Managed Agents server can accept single sign-on tokens without ever connecting to their OpenID Connect issuer. Normally it fetches signing keys from the `issuer_url` host and from the `jwks_uri` host in the issuer's discovery document. To have it take the keys from disk instead, save them as a JSON Web Key Set file and put the file's path in `jwks_file`, within that issuer's `auth.issuers` entry in the YAML settings file.